Months after her company launched an AI coding tool, a learning and development manager at a retailer faces a steady stream of training requests. She asks who should teach, and where the material should come from.

Anthropic's guide "Scaling agentic coding across your organization" points to people already on staff. In the step it calls scaling through internal expertise, the pilot users, who were the first developers to work with Claude Code, evolve into internal consultants as adoption grows. Eventually, the guide says, the organization reaches the point where it can run its own agentic coding workshops. Early adopters lead the sessions and create ongoing educational content inspired by their own learnings.

She invites the original pilot developers to lead the first workshops and asks each of them to turn what they have learned into material colleagues can reuse.